The Zoho Payroll MCP connector on Claude's marketplace can, according to its listing, automate payroll workflows and monitor payment and compliance status. The listing attaches a condition to both abilities: the connector must have the required permissions. These functions sit alongside its broader role, which the listing describes as letting AI assistants manage payroll processing and employee compensation using natural language.